**Case study: a literature survey that outgrew its budget**

A small research group built a tool on the Claude API that reads several hundred papers on a topic and produces a written survey. The first version sent everything to Claude Fable 5.2 (`claude-fable-5-2`), the latest Fable model, because multistep deep research and analysis carried through to a finished document are among the workloads that it suits. As usage grew, the group needed to spend less, but it did not want to drop the frontier model from the tool.

The group adopted a multimodel strategy, which means pairing a lower-cost model with a frontier model so that most tokens are billed at the lower rate. Looking at the job, they found that extracting methods and results from each paper was bulk work, while planning the survey and writing it up was the demanding part.

That split matches the orchestrator-and-workers pattern. An orchestrator delegates bulk work, and workers, which are the lower-cost models, take it on. The group kept Claude Fable 5.2 as the orchestrator and chose Claude Haiku 5.5 for the workers, since Claude Haiku 5.5 offers the lowest latency and price and suits subagent tasks.

One member asked whether Claude Opus 5.6 (`claude-opus-5-6`), the latest Opus model, could orchestrate instead. The group agreed to compare the two on benchmark tests built from their own prompts and papers, looking at accuracy, response quality and edge cases. Before writing that comparison, they read the breaking changes and feature support that Anthropic documents for Claude Opus 5.6, as they had already done for Claude Fable 5.2.